Once an HTTP-based MCP server is reachable from beyond localhost, it should have bearer auth; its Host/Origin validation should stay on whether it is exposed or not. A server that talks over stdio has a different constraint: stdout is the protocol channel, so no code should print there, and messages can go through `console.error` to stderr.

```typescript
console.error("example-mcp-server running on stdio");
```

Both rules are implementation items in the quality checklist of the Node/TypeScript MCP Server Implementation Guide (SDK v2), from Anthropic's mcp-builder skill.